**The February 19, 2025 update to Anthropic's Privacy Policy**

The Anthropic Privacy Policy update effective February 19, 2025 was a set of minor changes. Its purpose was to clarify how users can use Anthropic's services, including optional features. Anthropic gave two examples of such optional features: integrating with other applications and sharing content with others.